**The `value` prop during a redraw in a Claude Code mod**

The `value` prop of an `Input`, the text field element in a Claude Code mod, sets the text the field starts with. It also decides what happens to typed text on a redraw. If the mod's `ui.render` hook, which returns what to draw, runs again while the user is typing, the field keeps their text provided the hook passes the same `value` each time. Passing a different `value` replaces the user's text with the mod's own.

```javascript
Input({
  key: 'new-note',
  label: 'Note',
  value: '', // unchanged across redraws, so typed text stays
})
```